**Q: Our remote MCP server uses mutual TLS. Which certificate does Claude Desktop on 3P send, and is it fine to make the certificate optional on the server side?**

For a remote server in `managedMcpServers` that requires a TLS client certificate, Claude Desktop takes the first matching certificate from the operating system's certificate store and presents that one.

Don't make it optional. A server that accepts a connection lacking a certificate ends up receiving tool calls without one. Configure the server so that, when no certificate is presented, it either rejects the TLS handshake or responds with HTTP 403.